**Q: Once the corporate-legal plugin is configured, which settings do people typically end up revisiting?**

The cold-start-interview skill, the setup interview for the corporate-legal plugin in Anthropic's claude-for-legal repository, names the practice profile sections most often adjusted after first setup. They are the M&A materiality thresholds, the disclosure schedule format and issues memo template, and the entity tracker cadence. The practice profile is the plain text config file where your interview answers are stored, and the skill says anything you answered can be changed. You can edit the file directly for a quick fix, such as a new threshold, or refresh one module with `/corporate-legal:cold-start-interview --module [m&a | board | public | entities]`.